**I assumed that turning on the Claude Code sandbox means commands can only see my project folder. My `~/.kube/config` is safe, right?**

It isn't. Claude Code's Bash sandboxing is far more permissive about reading than about writing. By default, a sandboxed shell command can read most files that you can read on the computer running Claude Code, and that includes credential files such as `~/.kube/config` and `~/.npmrc`. Only some common credential locations are hidden, such as `~/.aws` and most of `~/.ssh`. That hiding works on macOS, Linux, and WSL2, needs Claude Code v2.1.341 or later, and doesn't apply in some Claude Desktop sessions. To keep sandboxed commands away from your Kubernetes config, add a `deny` entry for its path to `sandbox.credentials.files` in `~/.claude/settings.json`.